More than one customer-managed encryption key (CMEK) procedure involves AWS KMS, so check which one is yours before creating a key. One is "Set up CMEK with AWS KMS". The other is specific to Claude Platform on AWS and consists of creating a KMS key in your AWS account and attaching it to a workspace. To choose, open the Claude Console and look at the sidebar. The Claude Platform on AWS steps apply only when it shows **Account managed by AWS**; in its absence, follow the first procedure.